**Hiring, termination and classification skills in `employment-legal`**

Three review skills in the `employment-legal` plugin, from Anthropic's anthropics/claude-for-legal repository, deal with individual hires, terminations and engagements. `/employment-legal:hiring-review` reviews offer letters and restrictive covenants and performs a jurisdiction check. `/employment-legal:termination-review` reviews a termination with high-risk flag detection. `/employment-legal:worker-classification` classifies a proposed worker engagement and flags misclassification gaps.